A layout quality check is a line in the prompt that asks the Claude app to review a spreadsheet it has made before finishing. One wording is: "Make sure column widths and row heights accommodate the content, and images are properly sized as small thumbnails that don't overlap text." A shorter one is "verify everything displays correctly". The check helps Claude catch text that gets cut off, images that cover data, and cells that are too cramped or too spacious before the user opens the file.